An administrator at a web agency has a nightly review job that works from his terminal but cannot see the API key under cron. He wrote the key into a file as `ANTHROPIC_API_KEY=...` and has the job load that file, yet Python still doesn't receive it.

Cron starts with almost no environment and strips `PATH` to a minimum, so the scheduler has to supply both. The Claude Cookbook's scheduled repository reviewer (`scheduled_review.py`, Claude Agent SDK for Python) handles this with an environment file that the cron job sources:

```bash
# /srv/reviewer/reviewer.env, sourced by the cron job
export PATH=/usr/local/bin:$PATH
export ANTHROPIC_API_KEY=your_key_here
```

His file lacks the word `export`. A plain `KEY=value` assignment sets a shell variable that the Python process never inherits. `PATH` should cover the directories holding the binaries the job needs. The file should be restricted with `chmod 600` while still empty, before the key goes in.